**New to rate limiting. I rolled back a plugin's served version once, got "429 Too Many Requests," and I'm not sure what I did wrong.**

Possibly nothing. The Plugins API for Claude Enterprise returns `429` when your organization goes over a rate limit, which is counted across all of its keys. It also returns `429` when the service briefly has no capacity for another upload, served-version change, or validation. A third cause applies only to uploads: the organization has exceeded its content-scan rate.

The handling is identical for all of them. Read the `retry-after` response header, which holds a number of seconds, wait that long, and then send the request again.